The Langfuse plugin for Claude Code supplies skills for five kinds of task on Langfuse, the open-source LLM engineering platform. The first is setting up tracing and observability in LLM applications. The second is migrating hardcoded prompts into Langfuse's managed prompt system. A third covers querying traces and datasets via the Langfuse CLI, and a fourth covers configuring CI/CD experiment gates for automated regression checks. The fifth is looking up Langfuse documentation, SDK usage and integration guides.